**Design note: prompt caches, fallback credit, and routing after a Claude refusal**

*Problem.* Our service holds multi-turn conversations on Claude Platform with prompt caching. When the first model refuses a request, we fall back by retrying on a second model. That retry is charged separately at the fallback model's prices, on top of anything billed for the refusal.

*Cache behavior.* A prompt cache belongs to a single model. What the first model cached is therefore not available to the fallback model, and the retry writes the conversation into the fallback model's own cache. Fallback credit reduces this cost: the portion that was already cached is billed at the cache read price in place of the write price. Read prices differ by model, so our estimates must look up the rate per model.

*Redeeming the credit.* The work depends on who performs the retry.

- With server-side fallback, the credit is applied for us.
- With client-side fallback, the credit is also applied for us.
- With a retry we write ourselves, we must send the token from the refusal along with the retry.

*Routing later turns.* Once a fallback has answered, we direct the rest of that conversation to the model that answered. Returning to the first model would spend an attempt that is likely to be declined again. The tradeoff is that those later turns no longer use the first model.

*Decision.* Any hand-written retry path carries the refusal's token forward, and each conversation records which model last answered so that subsequent turns go there.